Suppose a team runs its test tickets through a classifier built on the Claude API and collects an accuracy figure and a cost figure. Is that outcome good enough? The script alone cannot say. To pick between methods impartially across many tests, and to see what needs adjusting to meet its requirements, the team also has to settle in advance what counts as success. These clearly established thresholds and benchmarks are a required part of a proper ticket-routing evaluation.